# How to run a first session on a Kubernetes install of self-hosted Claude Managed Agents

These steps assume that both Helm charts are installed: `cma-server`, which runs the servers, and `cma-sandboxes`, which runs the dispatcher and the sandbox pods. The object names are those of a new install (`earlierNames: false` in the server values file). You need three terminals.

**1. Open a path to the server.** In the first terminal, forward port 8400:

```bash
kubectl -n cma-server port-forward --address 127.0.0.1 svc/cma-server 8400:8400
```

The `--address 127.0.0.1` flag makes the command fail when some other program holds the port. If that happens, stop here, free the port, and run the command again. The other program could read any keys that you send to it.

**2. Configure the `ant` CLI.** In the second terminal, set the base URL and load the server API key, which is stored in the `cma-server-keys` Secret:

```bash
export ANTHROPIC_BASE_URL=http://127.0.0.1:8400
export ANTHROPIC_API_KEY=$(kubectl -n cma-server get secret cma-server-keys -o jsonpath='{.data.CMA_SERVER__API_KEY}' | base64 -d)
```

Keep `127.0.0.1` in the URL and don't substitute `localhost`.

**3. Start a session.** Follow the quickstart's steps to create an agent, start a session, and ask the agent to run a command. Where the quickstart names the environment `compose-sandbox`, write `default`, which is the environment that the charts create.

**4. Match the reply to a pod.** The agent answers with the hostname of the pod that ran the command. In the third terminal, list the pods:

```bash
kubectl -n cma get pods
```

A pod with that name appears next to the dispatcher's. By default it's removed about 5 minutes after the agent's turn ends. If you missed it, ask the agent to run `hostname` again. Ctrl+C leaves the chat.